**feature-risk-assessment: the closing decision tree**

The feature-risk-assessment skill in the product-legal plugin of Anthropic's claude-for-legal repository tells Claude to end with a next-steps decision tree, following `## Outputs` in the plugin's CLAUDE.md configuration file. The tree has five default branches: draft the X, escalate, get more facts, watch and wait, and something else. Claude is to customize the options to what the skill just produced, since the defaults are "a starting point, not a lock-in." In the skill's words, "The tree is the output; the lawyer picks."